**Am I sending my AWS credentials to Anthropic?**

*I assumed Workload Identity Federation from AWS meant handing the role's AWS credentials over to the Claude API. Is that the exchange?*

What you exchange is a different object: an OIDC identity token signed by AWS. Your workload calls the STS `GetWebIdentityToken` API, authenticating to AWS with its ambient credentials, meaning the ones it already has from where it runs. STS responds with a token that asserts the caller's IAM identity. That signed token is the credential traded for Claude API access.

So the AWS credentials serve to obtain the token from STS, and the token states who the caller is. Since Lambda, EC2, ECS, and EKS workloads can all have AWS credentials, one integration serves all four.